**Viewer cannot list Safety Cases, although listing is read-only**

Browsing Safety Cases with `GET /v1/compliance/review/cases`, or notices with `GET /v1/compliance/review/notices`, is out of reach for `roles/claude.viewer` and `roles/claude.user` on Claude Models on Google Cloud (Anthropic managed). Access to the Safety Cases API spans all of an organization's workspaces, and only `roles/claude.admin` among the predefined roles grants it. The permissions involved are `complianceReviewCases.list` and `complianceReviewNotices.list` for those two calls, alongside `complianceReviewCases.get`, `complianceReviewCases.update` and `complianceReviewItems.get`.